Inheriting a Terraform setup from a departed teammate, Nadia at a media agency wants to learn which of the agency's own encryption keys, if any, protects a particular Claude workspace's data, and how such a key would have been set up.

The `external_key_id` attribute of the `anthropic_beta_workspace` data source, in the Anthropic Terraform provider (public beta), holds the answer. It is the ID of the customer-managed encryption key (CMEK) configuration for the Workspace; when set, data stored for that Workspace is encrypted with the referenced key. On the data source it is read-only.

Setting this field requires CMEK to be enabled for the organization, and key configurations are created with the External Keys API. Nadia should also know that the field is write-once: an attached key cannot be detached or replaced.